**Q: We run Claude in Microsoft Foundry, hosted on Azure, and want to upgrade to Claude Opus 5.6. I figured Foundry is Foundry, so our in-conversation effort changes carry over. Right?**

They won't on that hosting. Per-message effort, the Messages API beta that adjusts effort for later turns through a `system` message, covers five models on Microsoft Foundry (hosted on Azure): Claude Opus 5.5, Claude Opus 5, Claude Sonnet 5.6, Claude Sonnet 5.5 and Claude Haiku 5.5. Claude Opus 5.6 isn't included. Microsoft Foundry (hosted on Anthropic) is broader, with ten models: those five plus Claude Opus 5.6, Claude Fable 5.2, Claude Fable 5.1, Claude Mythos 5.2 and Claude Mythos 5.1. To keep the feature, stay on a listed model on Azure hosting or use the Anthropic hosting. Both require `mid-conversation-output-config-2026-07-01`.